Confirming that an agent has really gone quiet on a self-hosted Claude Managed Agents server means looking at your containers or pods, not just at the API. Sandboxes can keep going after a pause when their worker is no longer in contact with the server, when their work item was force-stopped (code running in the sandbox can do that), or when the session they belong to is terminated, archived or deleted. The agent's status reflects the server's records of that agent's own sessions and nothing more, so any of these sandboxes may still be alive while `status.type` reads `paused`.